An office manager at a small architecture firm keeps a list of the tools that colleagues add to Claude. One architect wants help producing slides as PDF files, and the manager asks what the add-on contains and which address it talks to.

The add-on is LaTeX to PDF, a plugin in the Claude marketplace, and its listing answers under the heading "What's included". Two components appear there. The first is Pagespool for LaTeX, which the listing says connects to api.pagespool.com. The second is latex-to-pdf, described as being for use before writing or compiling LaTeX, the typesetting language from which the PDF is produced. For her list, the manager records both names, Pagespool for LaTeX and latex-to-pdf, and notes api.pagespool.com beside the first, because that is the component the listing ties to the address.